**Getting the token onto the sign-in request**

Ingrid manages laptops for an engineering department. The token script is already on every machine, but the proxy in front of the company's Claude apps gateway also checks for the extra header at the moment developers sign in, and she has to decide where the setting goes.

For Claude Code to send the header at gateway sign-in, the `customHeadersHelper` key, which names the script that prints the header, belongs wherever the gateway URL is set. That means each managed settings file, macOS profile, or registry policy carrying the URL. Ingrid's `managed-settings.json` becomes:

```json
{
  "forceLoginMethod": "gateway",
  "forceLoginGatewayUrl": "https://claude-gateway.internal.example.com",
  "parentSettingsBehavior": "merge",
  "customHeadersHelper": "/usr/local/bin/gateway-headers.sh"
}
```

Her Mac group gets the gateway URL from a macOS profile, so she adds the key there too. Developer machines need Claude Code v2.1.341 or later.